**Testing whether Claude created a file during a Claude Code plugin eval**

A plugin that should produce an output file, or should avoid leaving one behind, can be checked by matching a glob against the files Claude made during the eval run. Anything not created in that run is ignored by the check. The glob goes in `path`, and adding `exists: false` turns the test into "nothing Claude created matches". In `claude plugin eval`, which needs Claude Code v2.1.269 or later, the grader providing this is `type: file_exists`.

```markdown
---
type: file_exists
path: "*.tmp"
exists: false
---
```